Long text bound for a connector may not appear in the tool call itself, in those organizations where Claude can pass it by file. A remote (cloud) session transcript from the Claude Enterprise Compliance API supplies it at the end of the tool result instead, one entry for each reference in `input`. Expect no entry for file uploads or attachments. One may also be absent after a denied call, a run that the user interrupted, an edit made to the text before it went out, or a session on a self-hosted runner pool. The reference to look for is `sha256:<hash>:<path>`.